**Q: Which topics is an AI model actually strong on?**

The ones in what Claude Academy's AI Capabilities and Limitations course calls the capability zone. A topic sits in that zone when it appeared in the model's training data frequently, recently, and consistently. Read "recently" carefully: it means recent within the training period, not recent relative to today, because the model's knowledge is frozen at its knowledge cutoff date. In your own field, the likely candidates are mainstream, well-documented, stable subjects, the kind of thing any informed colleague would know. The opposite is the limitation zone, which holds rare, post-cutoff, niche, local, or contested topics.